A sales coordinator named Tomás wants a weekly pipeline summary posted in a Zoom channel under his own name, so colleagues see it as coming from him. The developer helping him needs to know which of Zoom's two chat integration types fits.

According to the Team Chat get-started guide in the Zoom plugin of Anthropic's knowledge-work-plugins repository, that is the user type, which runs on the Team Chat API. Three things define it:

- Auth is `authorization_code`, also called User OAuth.
- The endpoint family is `/v2/chat/users/...`.
- Messages appear as sent by the user.

The third property is what Tomás asked for. The alternative, the bot type on the Chatbot API, would show the summary as coming from a bot. His developer builds the integration around `authorization_code` auth and makes calls under `/v2/chat/users/...`.